Team lead Kwame wants a one-line report after each delegated refactoring job: how many files were edited, how many shell commands ran, and how many lines changed. His current script parses the helper agent's prose answer for numbers and often finds none.

The TypeScript Agent SDK reports these counts as data. A completed `AgentOutput`, the result that the `Agent` tool returns from a subagent, may include a `toolStats` object with `readCount`, `searchCount`, `bashCount`, `editFileCount`, `linesAdded`, `linesRemoved` and `otherToolCount`, plus an optional `frameCount`.

```typescript
import type { AgentOutput } from "@anthropic-ai/claude-agent-sdk/sdk-tools";

function report(out: AgentOutput) {
  if (out.status !== "completed" || !out.toolStats) return;
  const s = out.toolStats;
  console.log(
    `edits ${s.editFileCount}, bash ${s.bashCount}, +${s.linesAdded}/-${s.linesRemoved}`
  );
}
```

`toolStats` itself is optional and exists only on the `"completed"` variant, so Kwame's code tests both conditions. The published type omitted `toolStats.frameCount` before v2.1.207.